**Better than control, or not worse than control**

A trial can aim to show that an intervention is better than control, which is called superiority, or that it is not worse than control, which is called non-inferiority. Separately, it can be a randomized controlled trial (RCT) or a single-arm study. Both distinctions are to be resolved before any sample size is worked out, and superiority applies by default when the user is asked to choose. These two axes are how Step 4 of the clinical-trial-protocol skill in Anthropic's life-sciences repository determines study design.